**Which Zoom plugin skills a file transcription job draws on**

When a transcription pipeline needs a source for storage or downloads, the Zoom plugin for Claude offers its `rest-api` skill as an optional addition. If webhook handling needs hardening, the optional skill is `webhooks`. Both sit alongside `scribe`, which takes the primary role. This arrangement of one primary and two optional skills is the chain given in the plugin's Scribe Transcription Pipeline use case for Zoom AI Services Scribe, in the anthropics/knowledge-work-plugins repository.